# Worked example: what a message thread saved on scanned pages

The Claude Cookbook's latency optimization notebook, published November 2, 2026, measured message threads on the Claude API. A thread, which is a beta feature, stores the conversation on the server so that the client does not resend it on each call. Heavy content such as images is where resending hurts most, so the test opened a conversation with scanned ledger pages of about 1 MB each and asked several questions about them.

The setup was Haiku 5.5 at low effort with thinking disabled and prompt caching on in both arms. Because the call that creates a thread uploads the full conversation, the reported time to first token (TTFT, the wait until any response appears) covers only the later calls.

| Pages | Prompt tokens | TTFT, caching | TTFT, caching + thread | Request, caching | Request, caching + thread |
|---|---|---|---|---|---|
| 4 | 30,165 | 0.61s | 0.40s | 5.6 MB | 0.3 KB |
| 8 | 49,209 | 0.82s | 0.48s | 11.2 MB | 0.3 KB |
| 16 | 87,297 | 1.27s | 0.63s | 22.3 MB | 0.3 KB |

Subtracting the TTFT columns gives savings of 0.21s, 0.34s, and 0.64s. The gain rose with page count, and at 16 pages the thread halved the wait. The threaded request stayed at 0.3 KB at every size because it carried one short question.

Prompt tokens were identical in both arms. Claude reads the entire conversation on every call whether or not a thread is in use, so the test cost the same either way: a thread removes upload time and leaves the token count alone. Conversations packed with documents or hundreds of tool results are the other cases where skipping the resend matters more. Latency varies with service conditions, so a rerun may produce different numbers.